**Retrieve a Memory: example 200 response (Amazon Bedrock)**

Retrieve a Memory, the beta Claude API endpoint on Amazon Bedrock that returns one text document from a memory store, answers a successful request with status 200 and a `BetaManagedAgentsMemory` object. The example response has ten fields, with `type` set to `"memory"`:

```json
{
  "id": "id",
  "content_sha256": "content_sha256",
  "content_size_bytes": 0,
  "created_at": "2019-12-27T18:11:19.117Z",
  "memory_store_id": "memory_store_id",
  "memory_version_id": "memory_version_id",
  "path": "path",
  "type": "memory",
  "updated_at": "2019-12-27T18:11:19.117Z",
  "content": "content"
}
```